**What does `sub` look like in agent tokens after upgrading self-hosted Claude Managed Agents? I have a rule that can't use anything else.**

After an upgrade from 0.17.0 or earlier, the `sub` claim ends with this:

```
/issuers/<tenant>/agent/<agent-id>
```

The `<tenant>` part is normally `default`, so the ending is typically `/issuers/default/agent/<agent-id>`.

Since your rule must use `sub`, have it match both the value it matches now and the new format. A deny rule that knows only the old format silently stops applying after the upgrade. For rules that have a choice, `agent_id` is the claim to match on.